Migration from a static Claude API key to Workload Identity Federation (authentication with short-lived tokens from your identity provider) takes four steps and avoids downtime:

1. Configure federation alongside the existing `ANTHROPIC_API_KEY`, and confirm the federation rule matches the workload's token.
2. Run `ant auth status`. The API key still wins here, since it ranks above federation.
3. Unset `ANTHROPIC_API_KEY` wherever it is injected, then rerun `ant auth status` and confirm federation wins.
4. With the workload running on the federated token, delete the key on the Claude Console's API keys page, `platform.claude.com/keys/api-keys`.